What should the user see, and when? If the answer includes Claude's reasoning, show a summary of the thinking. If the answer is a status line while Claude thinks, use thinking titles. If it is a status line for each step of a tool-calling run with no reasoning visible, the fitting feature is progress updates, Claude's brief notes between tool calls, whose display setting is in beta on the Claude Messages API for select models.